"A tight setup beats elaborate configs all day long," said Kris Efland, VP of Engineering at Deepgram, whose Claude Code configuration amounts to a CLAUDE.md file plus a few slash commands. On that base, engineers begin in plan mode, refine the plan until it is right, and then hand execution and verification to Claude. Links to Slack, Asana, GitHub, Grafana and other everyday systems go through MCP, the Model Context Protocol.